Microsoft Foundry has two hostings, and per-message effort (the Messages API beta for setting a new effort level partway through a conversation) covers twice as many models on one as on the other. Hosted on Anthropic, Foundry supports ten models. Hosted on Azure, it supports five: Claude Opus 5.5, Claude Opus 5, Claude Sonnet 5.6, Claude Sonnet 5.5 and Claude Haiku 5.5. Claude Opus 5.6 is not on the Azure-hosted list, and neither is any Fable or Mythos model.